A solo developer is building an internal tool for a sales team. It must schedule webinars, pull attendance numbers and then post a message in the team's chat channel, and he wants to know which reference files to open.

The Zoom plugin for Claude in anthropics/knowledge-work-plugins answers this through its `build-zoom-rest-api-app` skill, whose first two reference groups cover his needs. Core APIs holds six files: `references/meetings.md`, `references/users.md`, `references/webinars.md`, `references/recordings.md` (cloud recordings), `references/reports.md` and `references/accounts.md`. Communication holds five: `references/team-chat.md` for Team Chat, `references/chatbot.md` for interactive chatbots, `references/phone.md` for Zoom Phone, `references/mail.md` for Zoom Mail and `references/calendar.md` for Zoom Calendar.

For this tool, the webinars file covers webinar management and registrants, the reports file covers usage reports and analytics, and the Team Chat file covers messaging.